**Q: Could someone spell out what beats what when the Anthropic Terraform provider hunts for credentials? I mostly care about the two extremes.**

At the top is the provider block itself: a `profile`, `api_key` or `auth_token` argument there wins over everything else. At the bottom is the active profile, which serves as the last fallback. The whole order, where the first match is used:

1. `profile`, `api_key` or `auth_token` in the provider block
2. `ANTHROPIC_API_KEY`
3. `ANTHROPIC_AUTH_TOKEN`
4. The profile named by `ANTHROPIC_PROFILE`
5. The federation environment variables
6. The active profile

The active profile is therefore used only when steps 1 through 5 all come up empty. Any one of those earlier sources being found is enough to displace it.